`terminationGracePeriodSeconds` is the setting to raise when the pod of a Claude Code self-hosted runner is killed mid-drain. Set it to at least the value that the runner logs at startup. A separate failure, a session ending with `Out of memory. The kernel killed`, has a different remedy: give the runner more memory. Both apply to self-hosted environments, which are in public beta on Team and Enterprise plans.